Documents are the subject of four approval tools that Claude gets through the Adobe Workfront plugin. As the names suggest, a lookup of a document version by name maps to `approvals_find_document_version_by_name`, and a lookup by version ID maps to `approvals_get_document_by_version_id`. Documents by project correspond to `approvals_get_documents_by_project`, while document scope corresponds to `approvals_resolve_document_scope`.